**Q: My homemade chat loop deletes old messages as conversations grow and rebuilds assistant turns from just the text. It runs on Claude Mythos 5.1. Safe to move to Claude Mythos 5.2?**

Test it before switching, because both habits break the conditions for being unaffected by the prefix check. On Claude Mythos 5.2 and Claude Fable 5.2, that check returns a 400 error if anything before a thinking block has changed.

Code that builds its own requests needs to:

* Hold `system` and `tools` constant for the whole conversation.
* Only add to `messages`, never changing, reordering, or removing an earlier message.
* Send each assistant turn back exactly as the API returned it, with every block in the same order.

Code coming from Claude Fable 5.1 that changes the system prompt, tools, or history needs the same testing.